`entra_scope` requires `graph_client_id` in the Claude Office add-in manifest. The claude-for-msft-365-install build script enforces that pairing but does not check the scope string itself: any non-blank value is accepted, and Entra validates the syntax at sign-in. A malformed scope therefore surfaces as an `AADSTS` error, not a build failure. Both keys are manifest-only, because the add-in needs them to initialize NAA before it can read extension attributes or call the bootstrap endpoint.